**Q: Our script hit `cannot_sign_out_membership_admin` on the Claude platform. Am I right that this is about what the person behind the key is allowed to do?**

Yes. In the beta organization Users API, `cannot_sign_out_membership_admin` means two things are true: the member you tried to sign out is a membership admin, and the person the API key or token belongs to is not allowed to sign out membership admins. It is returned with HTTP status 403 by the Sign Out User endpoint:

```
POST /v1/organizations/users/{user_id}/sign_out
```

The error's `details` object has the type `BetaCannotSignOutMembershipAdminErrorDetails` and holds `error_code: "cannot_sign_out_membership_admin"`, so your script can tell it apart from the other three sign-out errors that share status 403.